**Do I need to write cleanup code for Managed Agents transcripts, or do they go away when a session wraps up?**

Plan on deleting them yourself. In Claude Managed Agents, a session is a stateful resource, and its transcript persists until you delete it. The end of a run doesn't remove it.

The confusion often comes from a different statement: each new session starts with a fresh context by default, and the state an agent built up is gone when the session ends. That describes what the agent can draw on next time, which memory stores (in beta) exist to extend. It doesn't mean the transcript was erased.

The data handling terms that cover `/v1/sessions` are in line with this: not eligible for zero data retention (ZDR), except for self-hosted Managed Agents under Legacy ZDR.